**Q: `ERR_BLOCKED_BY_CLIENT` in the browser while testing a Zoom Team Chat app. Cause?**

Usually it is something on the browser side getting in the way. The Team Chat runbook in the partner-built Zoom plugin from anthropics/knowledge-work-plugins says that `ERR_BLOCKED_BY_CLIENT` usually means interference from an extension, an ad blocker or a privacy filter. It suggests three checks: re-test in Incognito, temporarily disable blockers for the host, and validate with curl first. This lines up with the runbook's decision tree, which attributes a call that works by curl but fails in the browser to a blocked client or cached old JavaScript.